A site reliability engineer avoids the mouse whenever he can. Reaching for small icons to start a conversation with Claude interrupts the way he works in VS Code, and he wants a keyboard route instead.

VS Code's Command Palette gives him one. With the Claude Code extension installed, the chat panel where he talks with Claude can be opened by a command:

1. Press `Cmd+Shift+P` on a Mac, or `Ctrl+Shift+P` on Windows or Linux.
2. Run **Claude Code: Open in New Tab**.

He uses a Linux workstation at the office and a Mac at home, so the shortcut he presses differs between the two machines, while the command he runs has the same name on both. The icons in the editor and the **Claude Code** entry in the Status Bar remain available as alternatives.